`AssistantMessageError` is the Literal type in the Python Agent SDK for the `error` field of an `AssistantMessage`. It lists six values, shown below. The list is not exhaustive: the underlying CLI process can emit other types, such as `max_output_tokens`, and the SDK passes them through unmodified. Treat any unlisted string the way you treat `unknown`. The TypeScript `SDKAssistantMessageError` type lists the full set of values the CLI can emit.

```python
AssistantMessageError = Literal[
    "authentication_failed",
    "billing_error",
    "rate_limit",
    "invalid_request",
    "server_error",
    "unknown",
]
```